**Q: What ends the tool loop in the Rust MCP tutorial client? Could it run forever?**

It cannot, because the loop is capped. The Rust client in the 2026-07-28 Model Context Protocol tutorial keeps calling tools until a Claude response contains no `tool_use` block (a request to run a tool), for at most `MAX_TOOL_TURNS` iterations. Each pass sorts the response's content blocks: `text` goes into the final output, `tool_use` is collected for execution, and other types are ignored. When no `tool_use` remains, the joined text is returned.

```rust
for _ in 0..MAX_TOOL_TURNS {
    let mut tool_uses = Vec::new();
    for block in &content {
        match block_type(block) {
            "text" => {
                if let Some(text) = block.get("text").and_then(Value::as_str) {
                    final_text.push(text.to_string());
                }
            }
            "tool_use" => tool_uses.push(block.clone()),
            _ => {}
        }
    }
    if tool_uses.is_empty() {
        return Ok(final_text.join("\n"));
    }
    // run the tools and request the next response
}
```

The `block_type` helper reads a block's `type` field.